**Q: I assumed a channel's auto mode allow rules in Claude Tag override the workspace's rules. Is that how it works? And how do I approve something for just one channel?**

They stack instead of overriding. Allow rules, which pre-approve an action so Claude's permission checker doesn't stop it, carry down from a workspace or the **Slack** page (the organization-wide root) to the channels beneath, the same way custom instructions stack. A channel's own rules add to the inherited ones and never replace them.

For a single-channel approval, put the rule on that channel's scope, and no other channel changes. That placement suits rules unlocking sensitive systems, because allowed actions run without anyone approving them in the moment.